**Design note: tracking unfinished server tool calls in a Claude API agent**

An agent that offers Claude both server tools (run by Anthropic) and client tools (run by the agent) can receive a response with `stop_reason: "tool_use"` in which a server call is still incomplete.

**Detection.** The API sets no dedicated flag. The agent collects the `id` of each `server_tool_use` block and looks for a result block in the same response with a matching `tool_use_id`. Matched calls are complete and require no action. Unmatched calls are pending. The check also covers `mcp_tool_use` blocks from the MCP connector, which follow the same pattern.

**Pending call made directly by Claude.** The server tool has been deferred and has not started. When the agent returns its client `tool_result` blocks, the API joins them to the assistant turn that remains open, executes the deferred tool, and lets Claude proceed. The first block of the following response is the result for the earlier `server_tool_use` `id`. New content comes after it, and the response has its own `stop_reason`. Pairing therefore has to span responses.

**Pending call under programmatic tool calling.** The response looks alike but means something else. The client `tool_use` block was issued by code executing in the `code_execution` tool, and its `caller` field identifies the `code_execution` block responsible. That code is mid-run and waiting. The agent sends the same kind of user message, adds the `id` taken from the response's `container` field, and the paused execution resumes. The agent should not assume that the next response resolves the call, because the `code_execution` result block appears only after the code completes, and that can take more than one exchange of tool results.